Mei set up Claude Code to strip carriage returns from a CSV whenever it changes, and now her cleanup script fires over and over without stopping.

Her script runs on the FileChanged hook event, which Claude Code triggers after every change to a watched file on disk, including rewrites made by the hook itself. `perl -i` writes the file again even when it substitutes nothing, so each run sets off the next.

A hook that rewrites its own watched file needs a guard testing for precisely the thing it removes:

```bash
#!/bin/bash
FILE=$(jq -r .file_path)
if grep -q $'\r$' "$FILE"; then
  perl -pi -e 's/\r$//' "$FILE"
fi
```

Here `grep` looks for a CR at the end of a line, the same thing `perl` deletes. The run after a cleanup finds none and leaves the file alone. A looser test would still loop forever.